A custom-built always-on agent, as laid out in Anthropic's guide "Building always-on agents," starts every run with an event from the inbox, whether a user message, a webhook, or a timer. The worker, a service that reads the inbox, picks up the event and wakes the agent in a new or existing session. The agent reads its memory for a baseline, takes actions within its permissions, and updates memory with anything it has learned. When the run finishes, the agent pushes a row to the outbox of outgoing messages, and the dispatcher delivers the message to the user.